One customer, or the entire organization: those are the two scopes that the roles of an Enterprise Frontier Safeguards (EFS) Amazon S3 bucket can have. With the external ID `anthropic-efs:<organization_id>`, Anthropic's calls for the whole organization are accepted, and at a company that offers Claude to its own customers this can cover its other customers. With `anthropic-efs:<organization_id>:<user_profile_id>`, only calls for that one customer get through. The Terraform variable that selects the narrower form is `user_profile_id`. A bucket for such a customer must always be applied with it, supplied every time unless it's already written into the file.